**Several clusters, one new MCP server**

When a Claude Enterprise MCP tunnel stack runs on more than one cluster or host, a new MCP server has to be configured on all of them, so the same steps are repeated for each. Argo CD users switch off automated sync for the duration. The work ends with applying the edited configuration to the stack that is already running. This is the procedure for adding a route, the name-to-internal-URL entry through which the tunnel serves a server.